# How to add an organization in Claude for Government and get it ready

These steps are for tenant administrators. An organization is a workspace with its own users and seats, funded by a billing account, which is a pool of credits and seats.

## Create the organization

1. On the **Organizations** page, expand the **Add organization** section.
2. Enter a **Name**.
3. Fill in **Primary Owner email (optional)** or leave it blank.
4. Choose a **Billing account**, the source of the organization's credits and seats.

The organization shows up in the list right away, and you can click through to its organization admin view. It is not yet ready for people to use.

## Prepare it for use

1. **Route people into it.** On the **Identity and access** page, add a routing rule so that the right people are placed in the new organization when they sign in or are provisioned. A rule can also move people who are currently in another organization.
2. **Provide seats.** Give the organization seats on the **Seats** page. When its billing account has no pool of seats, the organization needs a seat tier of its own instead.
3. **Decide on a spend cap.** To limit how much the organization can spend from its billing account, set a cap on it on the **Billing** page. If you skip this step, the account's balance is the only limit.
4. **Check the import.** If the organization's people still need to import from Claude for Government Web, confirm that the import is enabled in the new organization.